Kwame teaches secondary-school history and asks Claude for help comparing two accounts of the same event. He has a method he wants modeled for students: identify each author, establish the context, and only then compare the claims. His requests describe the finished handout but say nothing about that method, so he keeps rearranging drafts afterward.

Process Description, part of the AI Fluency Framework in Claude Academy's course, covers this gap. It means guiding how Claude should approach or think about a task, including any specific methods, frameworks or steps it should follow. It is distinct from Product Description, which specifies the output. Kwame can add: "First note who wrote each account. Next set out the context of each. Compare their claims only after those two steps."